A developer maintaining a book club's video site notices that some members refuse the browser's camera prompt and then don't understand why nobody can see them. He wants the page to tell them what to do.

In the Zoom Video SDK for web, `startVideo()` or `startAudio()` fails when the browser denies camera or microphone permission. The Video SDK troubleshooting guide in the partner-built Zoom plugin for Claude (anthropics/knowledge-work-plugins) handles this by wrapping the call in try/catch and inspecting the error's type:

```javascript
try {
  await stream.startVideo();
} catch (error) {
  if (error.type === 'INSUFFICIENT_PRIVILEGES') {
    // Permission denied - guide user
    alert('Please allow camera access in browser settings');
  }
}
```

When `error.type` is `'INSUFFICIENT_PRIVILEGES'`, the code treats permission as denied and prompts the member to allow camera access in browser settings.